An eval hillclimb loop follows the eval-driven cost-reduction search whenever the user's stated goal is cost. The search seeks lower cost at equal-or-better quality for a Claude-powered app, and it assumes that an eval is available to measure that quality. Its typical occasion is a migration, in which the app moves from an older model and prompt to a current one. Apps without an eval use the no-eval cost checklist instead.